The plugin-dev frontmatter reference, in anthropics/claude-plugins-official, sets out best practices for the `description` field of a Claude Code slash command, the text shown in `/help`. It advises keeping the text under 60 characters, starting with a verb (Review, Deploy, Generate), being specific about what the command does, and avoiding redundant words like "command" or "slash command". "Review PR for code quality and security" is one of its good examples. "This command reviews PRs" is marked bad for the unnecessary "This command", and "Review" is marked bad as too vague.